`BetaTelemetryDestinationWorkspacesParams` is the type that a create or update request uses, in the Claude API's beta Telemetry Destinations endpoints, to set which of the organization's workspaces a telemetry destination covers. Telemetry destinations are the OpenTelemetry destinations that an organization registers. The type takes one of three forms:

```
BetaTelemetryDestinationWorkspacesParams =
  BetaTelemetryDestinationWorkspacesAllParams
  or BetaTelemetryDestinationWorkspacesIncludeParams
  or BetaTelemetryDestinationWorkspacesExcludeParams
```